The scope of fallback credit is the Messages API and nothing else. Within that API, the beta (`fallback-credit-2026-07-01`) lets a refusal hand back a token that makes a retry on another Claude model cheaper. Managed Agents falls outside this scope. When a turn is refused in Managed Agents, it is dealt with according to Claude Platform's guidance on refusals and fallback, and fallback credit plays no part.